**Claude Tag read-only mode does not freeze the reply mode**

The reply mode of a Claude Tag channel, `reply_mode` in the Claude Tag API (beta, Claude Enterprise organizations only), decides how Claude takes part in that Slack channel. The API is not its only writer. When a person picks a mode in Slack or in claude.ai, that pick replaces the stored value. The replacement happens even while Claude Tag read-only mode is in effect.